# Troubleshooting: failed requests behind the self-hosted Agent Proxy

These entries apply to Claude Code sessions in a self-hosted environment whose traffic passes through the self-hosted Agent Proxy (public beta, requires Claude Tag). A bundle is a named set of access, such as connectors and allowed domains, created in Claude Tag.

## Anthropic API calls fail with repeated 401s

Look through the allowed domains and credentials in your bundles for `api.anthropic.com`. A wildcard such as `*.anthropic.com` counts too, because it covers that host. Remove such entries, since the Anthropic API's host belongs in neither list.

## A request to a service is refused

A host has to be allowed by a bundle, or by a connector or domain added directly. Requests to any other host are refused, except for the Anthropic hosts that are allowed by default. Allow the host through one of those routes if sessions need it.

## An HTTPS git clone is refused

Clones over HTTPS follow the same rule as other requests, so the git host must be allowed. Clones that use Anthropic-managed git are the exception.

## The failing stage is unclear

Walk through the stages in order:

1. The proxy decrypts the request with its interception certificate authority (CA). Sessions need to trust that CA.
2. A request hook, if you installed one, may block the request or answer it itself.
3. The proxy describes the request to Anthropic in a check, and Anthropic's answer tells the proxy what to do.
4. An allowed request is forwarded from your network. The proxy adds the host's credential only if one is set up.

Anthropic API connections and GitHub traffic with Anthropic-managed git bypass some of these stages, so the list does not map fully onto them.